**After a dropped connection, which calls are owed an answer?**

A client that loses its stream and returns to a paused session in Claude Managed Agents (beta) has to work out which tool calls are pending. A new stream delivers only events emitted after it opens, so the event history is where to look. Find the newest idle event, `session.status_idle`, and read the IDs in `stop_reason.event_ids`. Don't treat them as exhaustive when the session has async tools, since pending calls can be missing from that list.